Quite different styles of Model Context Protocol (MCP) tool name can all be valid. `admin.tools.list` separates its parts with dots, `DATA_EXPORT_v2` combines uppercase letters, underscores and a digit, `user-profile/update` has a dash and a forward slash, and `getUser` has no separator at all. These four are the examples of valid names given in SEP-986, created on 2025-07-16. That proposal excludes protocol changes made after it became Final, so the current specification should be consulted too.